**I'm parsing exception text with a regex to work out whether Claude's API gave me a 4xx or a 5xx. It feels fragile. Does the Python SDK offer something better?**

Drop the regex and catch `APIStatusError`, which the Anthropic Python SDK raises when the API returns an error response. Two attributes carry the detail. `status_code` holds the status, and `response` holds the raw `httpx2.Response`, headers included:

```python
import anthropic

client = anthropic.Anthropic()

try:
    client.messages.create(
        max_tokens=1024,
        messages=[{"role": "user", "content": "Hello, Claude"}],
        model="claude-opus-5-6",
    )
except anthropic.APIStatusError as err:
    print(err.status_code)
    print(err.response)
```

Branch on `err.status_code` to separate 4xx from 5xx, and go to `err.response` when you need the response headers. A failure to reach the API at all is a different class, `APIConnectionError`.